# Saved logins, the sandbox, and Claude Code's managed settings

Claude Code reads settings at two levels that matter here. A user edits `~/.claude/settings.json`, while an administrator controls Claude Code's managed settings. Claude Desktop v19.28495.1, released on 2026-12-15, touched both.

Where Claude Code's own settings turn the sandbox on, that release cut sandboxed commands off from saved SSH and cloud logins. The remedy at the user level is to list each required folder under `sandbox.filesystem.allowRead` in `~/.claude/settings.json`. The file to edit is the one on the machine that runs the session.

A policy may block a user's `allowRead`. For that case, an administrator can set `sandbox.credentials.preset` to `"none"` in the managed settings. Two companion settings come with conditions. If this is the first managed setting, and only then, `parentSettingsBehavior` must be `"merge"` so that Desktop's policy is kept. On Windows, if people use WSL sessions, `disableWslSessions` also has to be `false` in machine policy.

The merge rule appeared again in a key added for third-party (3P) deployments. `allowedAdminConsoleOrgUUIDs` belongs in Claude Code's managed settings and names an Admin Console organization; after sign-in, that organization's settings are applied. An administrator who creates a new settings file for it adds this line to preserve Desktop's policy:

```
"parentSettingsBehavior": "merge"
```

Both administrator keys therefore raise the same question before editing: whether managed settings already exist. A first setting or a fresh file calls for the merge value.